A team lead at a small logistics startup has seen an example of a weekly summary of how developers use an AI coding assistant, and he wants the same thing for his four engineers without designing the layout from scratch.

The example he saw is the sample Claude Code Productivity Report, `sample-report-output.md`, in Anthropic's `anthropics/claude-code-monitoring-guide` repository on GitHub. The sample itself points the way: "To generate your own report, use the prompt template in report-generation-prompt.md." So he opens `report-generation-prompt.md` in that repository and uses its template rather than editing the sample file, whose figures are only sample data. The sample was generated by Claude Code using telemetry metrics and the Linear MCP integration, which supplies issue data from Linear, and the repository also includes a Prometheus and OpenTelemetry telemetry setup.